The Summ connector supports bulk editing of crypto transactions. A user who has linked their account at Summ, a crypto tax service, to an AI assistant can ask it to edit transactions in bulk. The Claude marketplace listing adds that there is an undo path for cases where a change doesn't land the way the user expected.